# Questions teams ask before adopting claude-tag-oncall

**What is it, and in what order should a team adopt it?**
The claude-tag-oncall plugin supplies oncall skills for @Claude in Slack. Its README proposes five steps. Setup with `oncall-init` comes first, the rotation handoff second, and sitreps during real incidents third. The fourth is using `incident-investigate` with a person working alongside, and the fifth is a periodic self-review routine together with whatever other sweeps the team wants.

**Is the first step a prerequisite?**
No. `oncall-init` writes a team's section of the oncall memory, the shared notes that every channel reuses, but the other skills work without it. If setup hasn't been done, they offer it once.

**What is a sitrep, and when is one worth requesting?**
A sitrep is a situation report, a short status update posted while an incident is live. The README suggests typing "@Claude sitrep" whenever someone joins late or a stakeholder asks where things stand.

**Does the person running the incident have to remember each update?**
They don't. Telling @Claude to post "every hour until resolved" lets it keep the cadence.

**How much detail does a scheduled routine need?**
Very little, because the skills fill in the detail. One of the README's example prompts runs the oncall handoff at every rotation change and posts the report in a new thread. Another, suited to the sweeps in step five, reads in full:

```
Each weekday morning, list alerts in this channel from the last 24 hours that nobody replied to,
with a one-line triage each.
```